Tool results in Claude's computer use tool consume tokens in addition to the overhead of declaring the tool. A tool result is what your application returns after running an action on the desktop. Screenshot and zoom images inside those results are billed as image input, and the tool execution results returned to Claude use tokens too. When the bash tool or the text editor tool works alongside computer use, each has its own token costs, which are counted separately.